A cost accountant notices that both the production file and the repair-ticket file have a column of "work orders" and is tempted to match them. The join-keys reference in the Claude for Manufacturing plugin's `data-consolidate` skill warns about this name collision. Maintenance systems also call their repair tickets "work orders," but a production work order and a maintenance work order are different records with different numbering, and joining one to the other produces nonsense. The skill therefore tells Claude to disambiguate every time, both in its output and in column names. It is to write "production work order" or "maintenance work order" in full, and never a bare "work order" or "WO." The accountant's two columns stay separate and carry distinct names.